At a language-learning startup, each learner gets separate agent memory. Kenji wants to tag every one with its learner and later ask for only one learner's records.

Tagging works; asking the list for a tag does not. A memory store has `metadata`, a Map of String of key-value pairs for your own use, such as the end user the store belongs to. The `anthropic_beta_memory_stores` data source in the Anthropic Terraform provider (public beta) returns it in `items`. A store has at most 16 pairs, keys are 1 to 64 characters long, and values are at most 512 characters. Lists can't be filtered by metadata, so Kenji fetches the stores and inspects the pairs himself:

```hcl
data "anthropic_beta_memory_stores" "all" {}

output "tags_by_store" {
  value = { for s in data.anthropic_beta_memory_stores.all.items : s.id => s.metadata }
}
```